**Why a busy learner's timestamp can look old**

A member can keep going through lessons in a Claude Academy course while the enrollment's last-change time in the Admin API stays put, because lessons move it only when the status changes. The time reflects the most recent of the enrollment being recorded, a status or badge change, or the member's move of the enrollment to your organization. An inactivity alert shouldn't rely on it. The field is `updated_at`, spelled `updatedAt` in PHP, `updatedAt()` in Java, and `UpdatedAt` in Go and C#.